# Labelling dropped thinking blocks in logs (Python)

With the preserved-thinking beta header on, the Claude API lists the replayed `thinking` blocks that it dropped in `input_transformations`. This helper labels the drops that stem from routing, which no change to the history will cure:

```python
ROUTING = {
    "model_binding_mismatch": "model cannot read this block",
    "organization_binding_mismatch": "block is from an unlinked account",
}

def routing_drops(input_transformations):
    return [
        (t["path"], ROUTING[t["reason"]])
        for t in input_transformations
        if t["type"] == "thinking_dropped" and t["reason"] in ROUTING
    ]
```

**First label.** Expect it when a Claude Fable 5.2 or Claude Mythos 5.2 conversation lands on an earlier-released model, for example Claude Fable 5.1, Claude Opus 5.5 or a refusal-fallback model. The call returns 200 whether `prefix_mismatch_behavior` is `"error"` or `"drop_block"`. Claude Opus 5.6 reads those blocks and does not trigger it. The label also fires, again with 200, when Claude Haiku 5.5 blocks reach any other model except Claude Opus 5.5, Claude Opus 5.6, Claude Sonnet 5.5, Claude Sonnet 5.6, Claude Fable 5.2 and Claude Mythos 5.2.

**Second label.** Claude Haiku 5.5, Claude Fable 5.2 and Claude Mythos 5.2 blocks are tied to the producing account or a linked one. A cross-account drop carries this reason on the Claude API and, where the model is offered, Google Cloud Vertex AI. Claude Opus 5.6 and Claude Sonnet 5.6 blocks have the same account restriction.

**Another origin-based cause.** The API can omit a block that came from another account if that account has lost its good standing. This applies to requests to Claude Fable and Claude Mythos models, Claude Opus 5, 5.5 and 5.6, Claude Sonnet 5.5 and 5.6, and Claude Haiku 5.5. The request succeeds and the answer is produced without that block's reasoning.